**Q: I do competitive intelligence at a biotech. What's the right way to get a rival's pipeline out of Claude's ClinicalTrials.gov connector?**

Ask about the company by name. The connector's `search_by_sponsor` tool finds all trials funded by a specific company or institution, such as "Pfizer", "NIH" or "Mayo Clinic", and it filters by condition and phase. It supports pharmaceutical pipeline analysis, competitive intelligence and drug development tracking.

A prompt that combines sponsor, phase and condition looks like this:

```
What Phase 3 oncology trials is Pfizer currently running? Show their cancer pipeline
```

Sponsors are not limited to drug companies, so the same tool covers trials funded by institutions like NIH or Mayo Clinic.